**Four mistaken beliefs about Claude Managed Agents, corrected for Ruby developers**

*"An update rewrites my agent in place."* It does not. Every version of an agent (the stored model, system prompt and tools) is immutable, so an update that changes something yields a new version and leaves the earlier one as it was. The object that comes back reports the new number:

```ruby
updated_agent = client.beta.agents.update(
  agent.id,
  version: agent.version,
  system_: "You are a helpful coding agent. Always write tests."
)
puts "New version: #{updated_agent.version}"
```

*"A general-purpose agent should get the web tools, just in case."* The rule runs the other way. `web_fetch` and `web_search` belong on only when the job, as it was described, needs the web, and a general-purpose or open-ended job is exactly the case that keeps both off. Tell the user how to change that later: the tool's entry in the toolset's `configs` array gets `enabled` set to true.

*"The `auto` permission policy means tools never wait for me."* Under `auto`, a tool call can still pause until it receives approval, and the loop that streams the session's events is what must reply. If no person is watching the run, the reply is `deny`. Answering `allow` to every paused call is never acceptable.

*"I can send the message and attach the stream a moment later."* A session's event stream delivers only what happens after it opens, so anything emitted in that gap never reaches it. Open it first:

```ruby
stream = client.beta.sessions.events.stream_events(session.id)

client.beta.sessions.events.send_(
  session.id,
  events: [{
    type: "user.message",
    content: [{type: "text", text: "Summarize the repo README"}]
  }]
)
```

All of these calls sit in the Ruby SDK's `client.beta` namespace.